Marcus is the only people partner at a growing software company. In a single week he screens candidates, prepares a new hire's first days, answers a question about company policy and helps managers get ready for review season. He wants one starting kit for all of this in Claude Cowork and would prefer not to write every prompt from scratch.

The Human Resources plugin for Claude Cowork is built for people operations. It covers recruiting, onboarding, performance reviews, compensation analysis and policy guidance. Adding it brings in skills, which are ready-made tasks invoked by a slash name. Among them are `/performance-review`, for structuring reviews, and `/people-report`, for headcount, attrition, diversity or org health reports. If an admin manages plugins at Marcus's company, the plugin may not be available to him yet.